Whether scRNA-seq (single-cell RNA sequencing) data carries labels shapes the choice of model in the selection guide of the scvi-tools skill, part of Anthropic's Bio-Research plugin. For labeled data, where the goal is label transfer or semi-supervised integration, the guide names scANVI. When the job on scRNA-seq data is imputation, differential expression or integration without supervision, the guide's choice is scVI.